**Budget amounts in Claude Managed Agents: unit, rates and scope**

A Claude Managed Agents budget caps a session's spend and has been available since August 7, 2026. Its amount is expressed in cents, which makes "500" a cap of $5. Spend is priced at public list rates. The budget can be placed on one session directly, or on a deployment. A deployment applies the budget it holds to each session that it starts.